`disableWslSessions` is a Windows registry policy value that turns WSL sessions back on in Claude Desktop v1.19367.0 or later. Desktop switches these Claude Code sessions off by default on devices it detects as organization-managed, for example when `C:\Program Files\ClaudeCode\managed-settings.json` exists. An administrator creates the value under HKLM, which needs administrator privileges to write, in either of two forms. The same value placed under HKCU doesn't enable WSL sessions.

```text
Key:   HKLM\SOFTWARE\Policies\Claude
Name:  disableWslSessions
Data:  REG_SZ false   or   REG_DWORD 0
```